ffmpeg's concat demuxer is what the QuickDesign CLI skill uses to join generated video segments into one file. A text file lists the segments in order, one line each, such as `file 'seg1.mp4'`, and ffmpeg reads it with `-f concat` and `-c copy`. The skill describes this step as mux-only, with no quality loss.

```bash
printf "file 'seg1.mp4'\nfile 'seg2.mp4'\n" > /tmp/concat.txt
ffmpeg -y -f concat -safe 0 -i /tmp/concat.txt -c copy final.mp4
```